Sam's company moved Claude Code to Amazon Bedrock, and a mod that used to reuse its cached instructions now misses the cache. The mod calls `$.model.complete` with its breakpoint in `system` and different text in `prompt` each time.

Claude Code begins the system prompt with an attribution block, and that block's fingerprint comes from the start of the user message. The `api.anthropic.com` endpoint strips the block before caching. Other endpoints receive it as part of the prompt, so a breakpoint in `system` can miss when `prompt` starts differently.

Through Amazon Bedrock, Claude Platform on AWS, Google Cloud's Agent Platform, Microsoft Foundry, or an LLM gateway, the breakpoint belongs in `prompt`. Sam moves the instructions, held in his own `RULES` string, to the front:

```javascript
prompt: [{ text: RULES, cache: true }, { text: e.args }]
```

This array form requires Claude Code v2.1.292 or later.